In unified Claude, the beta from Anthropic that merges chat and Cowork, every conversation begins as a chat. Some tasks need more than that. When a task has to run code or work with files, Claude carries on in a cloud environment that Anthropic manages, and it does so within the same conversation. Anthropic described this behavior when it announced the beta for Team and Enterprise plans on October 8, 2026.